**Planning a progress bar for fetched pages as they trickle in**

Long articles from Claude's web fetch tool must stream in chunks, like text does. I'd like to animate that. Which delta event carries the chunks?

None does. In a streamed Claude API response, the result block of a server tool (a tool the API executes itself, such as web fetch or web search) is delivered whole. A single `content_block_start` event holds the complete block, for example a `web_fetch_tool_result` or a `web_search_tool_result`, and no deltas follow it. Read the result straight from that event and treat it as finished.

The call behaves differently from the result: a `server_tool_use` block that Claude calls directly does stream with `input_json_delta` events. Where a particular tool uses its own event names, that tool's page documents them.